Following a reorganization, a contract-drafting tool has a new back-end identity selected in its Claude Console OAuth app. The lead developer is preparing to email every customer to ask them to reconnect, which is more than the situation requires.

The tool uses Linked billing (beta on the Claude API), so customers pay for Claude usage through their own Claude organization. Its operator service account, the non-human account that bills linked customers, was changed, not archived. Recovery goes like this:

1. Make sure that the back end authenticates as the new operator service account. That account must be a member of the app's default workspace, where requests with customers' own access tokens run.
2. Link again each customer whose tokens the product uses, following the guide "Link a customer again".

Customers who are billed only as the operator service account need nothing more.